**Trying newer models from a PHP app**

Lucía runs a recipe app written in PHP and wants to test the latest Opus and Sonnet models against her current one. Her code also has a switch over the reasons a reply can end, and she wants that list to be complete before she ships.

Version 1.24.0 of the Anthropic PHP SDK (2026-12-21) is the release to move to. It added two model identifiers, `claude-opus-5-6` and `claude-sonnet-5-6`, which she uses exactly as written. It also added a stop reason, the value that says why a response ended, named `schema_enforcement_failed`, so her switch gets a branch for it. The third addition in that entry was thinking titles, which arrived as a beta feature. Lucía raises her dependency to 1.24.0 or later to have all three in the SDK.